Researcher, Microsoft's reasoning agent in Microsoft 365 Copilot, could be powered by Anthropic's Claude Opus 4.1 as of the launch on September 24, 2025. The launch gave users model choice in the agent: they could select their preferred model to power in-depth work. Choosing Claude in Researcher depended on opting in first.